**Q: I told Claude to "find important emails" in Gmail and got weak results. Better phrasing?**

Describe who the emails are from, what they're about, or when they arrived. "Important" gives Claude nothing to filter on, since it doesn't say what matters to you. Compare it with these two requests:

- "emails from speakers about their session needs"
- "customer emails mentioning billing issues in the last week"

The first names a sender group and a topic, and the second adds a time window. Claude can find related messages in a connected Gmail inbox without exact keyword matches, but it relies on your direction, and the more context you provide about what matters, the better it can filter for what is relevant.